`MessageDisplay` hooks, which replace assistant text as it streams in Claude Code, need to return quickly. In the terminal, each batch of newly completed lines stays off the screen until the hook has returned. The event has a default timeout of 10 seconds. When a hook fails or exceeds its timeout, Claude Code falls back to showing the original text.